`pause_after_compaction` is a boolean option on the `compact_20260112` edit, which turns on threshold compaction in the Claude Messages API (beta header `compact-2026-01-12`). Threshold compaction summarizes older context once input tokens reach the `trigger` value, and this option makes the API pause right after the summary step. Used together with a `trigger` and a counter kept in your own code, it can enforce a total token budget. The number of compactions gives an estimate of cumulative usage, and the application can have the task concluded gracefully when that estimate reaches the budget.